**Amazon Bedrock: operator, tool location, setup**

On Amazon Bedrock, Claude Managed Agents (beta) works differently from other platforms in three respects. The operator of the service is AWS. The agent's built-in tools execute either in your own AWS account or on your own machine. Setup instructions come from AWS's documentation. Don't confuse this with Claude Platform on AWS, a separate platform on which Anthropic operates the service.